A consultant improves Claude-powered apps for three clients: a hotel concierge bot with 80 eval cases, a wine-pairing ranker, and a product-description writer with several hundred. She wonders whether one way of dividing cases suits them all.

Eval hill-climbing, the loop of reading failures, changing the app and re-scoring, offers three structures. Train/test is the default: transcripts from train are read, while test stays unread and gives the headline score. That fits the concierge bot. No split suits a small set or a cross-case metric such as pairwise ordering or ranking, which covers the wine ranker; its scores are labelled directional. A train/validation/test split is optional for large sets of roughly 150 or more cases, so the description writer qualifies, although for most evals the extra bookkeeping isn't worth it. The guiding rule is the lightest structure that gives a trustworthy held-out number.